A publisher of exam-prep material wants an entire question bank, perhaps 150,000 tokens, written in one response, and nobody needs it right away. The developer has heard that batch jobs allow longer answers and plans to try this with Claude Opus 4.5.

The longer limit exists, but for other models. On the Message Batches API, the beta header `output-300k-2026-03-24` allows up to 300k output tokens for Claude Opus 5.5, Claude Opus 5, Claude Opus 4.8, Claude Opus 4.7, Claude Opus 4.6, Claude Sonnet 5.5, Claude Sonnet 5, Claude Sonnet 4.6 and Claude Haiku 5.5. Claude Opus 4.5 is absent from that list. Its stated max output is 64K tokens, a figure that describes the synchronous Messages API.

To get the question bank in one piece, the developer picks one of the nine listed models, submits a batch and sends the beta header.